**Q: Will srt tell me if it's installed somewhere a sandboxed command could overwrite it?**

Yes. In Anthropic Sandbox Runtime (srt), `checkDependencies()` returns a warning when the package copy is placed that way, for example in `<project>/node_modules/` while the project is writable from the sandbox. The same warning is also logged under `SRT_DEBUG`.

The warning exists because a sandboxed command can rewrite such a copy, and the next `srt` started there runs the result unsandboxed. If you see it, move the installation outside every allowed write path, using a global prefix outside them or running `npx` from outside the project.